Does an operator who never configured workspace retention have anything to change before rolling back self-hosted Claude Managed Agents on Docker Compose? Yes. With no value set, idle cleanup uses a limit of 7 days before it deletes an idle session's `/workspace` files. The fix has to be written out in both releases' `.env` files, and it is safe even when the old release lacks idle cleanup entirely. Where the line is missing, add `CMA_SANDBOX_WORKSPACE_KEEP=0`.